**Worked example: a personal Claude Code settings file**

A developer who is new to a codebase wants three things from Claude Code: explanations along the way, high effort on Opus 5.5, and a compaction window suited to that model. She writes this in `~/.claude/settings.json`:

```json
{
  "outputStyle": "Explanatory",
  "modelSettings": {
    "claude-opus-5-5": {
      "effortLevel": "high",
      "autoCompactWindow": "auto"
    }
  }
}
```

**`outputStyle`.** An output style is a saved set of instructions that alters Claude's role, tone, and output format. The key takes a string naming a built-in style, such as Explanatory or Learning, or a custom style she wrote. Explanatory adds educational insights between tasks. Without the key, Claude Code uses the default style.

**`effortLevel`.** The entry holds Opus 5.5 at `high`. Any other model she switches to uses its own saved or default level. The field also accepts `"low"`, `"medium"`, and `"xhigh"`, and the entry could add `maxEffortLevel` to name the highest effort level Opus 5.5 may run at.

**`autoCompactWindow`.** The value `"auto"` selects the window tuned for the model; a token count of `100000` or more is the alternative. Running `/autocompact` would save to this same field. For Opus 5.5 it overrides a top-level `autoCompactWindow` in this file, and it needs Claude Code v2.1.288 or later.

**Placement.** Both `outputStyle` and `modelSettings` are unset by default and may go in user, project, local, or managed settings. She could move the same block to a project's `.claude/settings.json` or `.claude/settings.local.json`.